**Worked Example: Reviewing a Tool Against the mcp-builder Checklist**

Suppose a reviewer is looking at a hypothetical `jira-mcp-server` that already depends on v1 of `@modelcontextprotocol/sdk`. The Node/TypeScript guide in the mcp-builder skill (anthropics/skills) applies to such a project, whereas a new server would use the v2 guide. One tool fetches records over the network and returns all of them at once.

The reviewer starts with size. Because the result set could be large, the guide's quality checklist calls for filtering options, and pagination is applicable here. The response should also be compared with a CHARACTER_LIMIT constant and, if it is too large, truncated with a clear message.

Failure handling comes next. The tool assumes that every request succeeds, but the checklist wants every network operation to deal gracefully with timeouts and connection errors. Caught errors should be identified with proper type guards, checks that establish an error's type, such as `axios.isAxiosError` or `z.ZodError`.

A second tool repeats the same formatting logic and returns a differently shaped result. The reviewer asks for the shared logic to become a reusable function and for both tools, being similar operations, to have consistent return types.

After the fixes, the reviewer works through the testing and build items. `npm run build` must finish without errors, dist/index.js must exist and be executable, and `node dist/index.js --help` must run the server. The last checks are that every import resolves and that sample tool calls behave as expected.